The error "No data loaded in the vector database." in the Claude Cookbook's RAG (retrieval augmented generation) guide, dated July 2, 2024, means a search ran while the embeddings list was empty. A different message, "Vector database file not found. Use load_data to create a new database.", means the saved pickle file is missing from disk. Both are Python `ValueError` exceptions. The first comes from the `search` method of `SummaryIndexedVectorDB`, and the second comes from that class's `load_db()` method.